**Verifying Claude's discovery analysis before use**

Claude's discovery analysis accelerates a lawyer's review process and does not replace it. Before including anything from it in briefs, filings or client communications, the lawyer should double-check three things: that cited document numbers match the discovery index, that dates align with the case timeline, and that quotes are accurate. This applies even though Claude is strong at identifying patterns and organizing information across hundreds of documents.